**Q: I called the file list endpoint after my Claude Managed Agents run and got back everything I've ever uploaded. I assumed it only showed the session's results. Is this a bug?**

That is expected behavior. With no filter, the Files API List operation returns all files uploaded to your account. Narrowing it to one session takes the `scope_id` filter, which limits the results to files that session wrote to `/mnt/session/outputs/`.

Over HTTP, request `GET /v1/files?scope_id=...`. The TypeScript SDK equivalent includes the Managed Agents beta:

```ts
await client.beta.files.list({
  scope_id,
  betas: ["managed-agents-2026-04-01"],
});
```

Pick the form by what you need: leave `scope_id` out to review account-wide uploads, and include it to collect a single session's output files.